**My worker emits a few extra log lines after I've already sent the final result for an async call. Should I forward them to Claude?**

Drop them. With async tools on the Claude Messages API, a call starts with a `tool_result` whose `status` is `"running"`, may receive more running results as progress updates, and ends with a final result. After that final result, send nothing more for that `tool_use_id`. Any output that arrives later should be discarded by your application.

If you know that useful output is still on its way, hold off on ending the call. Send what you have as a late result with `status: "running"`, say in `content` that the work continues, and send the final result once the work is done.